When request content is assembled by other code, editing one particular block to add a prompt cache marker can be awkward. The Claude API offers automatic placement to Ruby callers: the marker lands on the last cacheable block without any block being changed by hand. To get it, give `client.messages.create` a top-level `cache_control:` argument.

```ruby
client.messages.create(
  model: :"claude-opus-5-6",
  max_tokens: 16000,
  system_: system_blocks,
  messages: history,
  cache_control: { type: "ephemeral" }
)
```